# Annotated Code: The create-viz Template

The create-viz skill, part of the Data Analyst plugin in Anthropic's knowledge-work-plugins repository, names two library options. The default is matplotlib with seaborn, which the skill calls best for static, publication-quality charts. The plotly library is used for interactive charts, and a user can ask for one with hover, zoom and filter by mentioning "interactive". The template below is for the default choice.

```python
import matplotlib.pyplot as plt
import seaborn as sns
import pandas as pd

plt.style.use('seaborn-v0_8-whitegrid')
sns.set_palette("husl")

fig, ax = plt.subplots(figsize=(10, 6))

# [chart-specific code]

ax.set_title('Clear, Descriptive Title', fontsize=14, fontweight='bold')
ax.set_xlabel('X-Axis Label', fontsize=11)
ax.set_ylabel('Y-Axis Label', fontsize=11)

ax.spines['top'].set_visible(False)
ax.spines['right'].set_visible(False)

plt.tight_layout()
plt.savefig('chart_name.png', dpi=150, bbox_inches='tight')
plt.show()
```

The first block after the imports sets the style to `seaborn-v0_8-whitegrid` and the palette to `husl`. The figure is then created with `figsize=(10, 6)`, and the chart-specific code follows. Every chart gets a bold title at size 14 and axis labels at size 11, which the template marks as always included.

Comments in the template ask for readable numbers. A percentage appears as '45.2%' rather than '0.452', currency as '$1.2M' rather than '1200000', and a large number as '2.3K' or '1.5M' rather than '2300' or '1500000'.

The two `spines` lines hide the top and right borders of the plot, which the template treats as chart junk. After `plt.tight_layout()`, the image is saved at `dpi=150` with `bbox_inches='tight'` and then shown.